A team that sells warehouse scheduling software is trying out Claude Fable 5. So far they have given it the same small tickets they gave earlier models, such as renaming fields and writing unit tests, and they cannot see what the upgrade buys them.

The trial is aimed too low. Testing Claude Fable 5 only on simpler workloads tends to undersell its range, because it is particularly effective at end-to-end work that takes a person hours, days, or weeks. The recommended approach is to start at the top of the difficulty range. The team picks a task harder than anything it would assign to prior models, perhaps rewriting the shift allocation engine. It then has Claude Fable 5 do three things: scope the task, ask clarifying questions, and carry it out. Claude Fable 5 still performs reliably on the straightforward tickets too.